# Design note: serving a TypeScript MCP upload server with Express

**Goal.** Let a Claude connector receive users' files through File Uploads and Downloads (`io.modelcontextprotocol/files`). The extension is experimental, so breaking changes are expected.

**Versions.** The layout follows Anthropic's TypeScript sample, which was run with `@modelcontextprotocol/server` 2.4.0 and served with `createMcpHandler`. The Python counterpart was run with `mcp` 2.3.0.

**Request path.**

```ts
import { createMcpHandler, Server } from "@modelcontextprotocol/server";
import { hostHeaderValidation, originValidation } from "@modelcontextprotocol/express";
import { toNodeHandler } from "@modelcontextprotocol/node";
import express from "express";

const FILES = "io.modelcontextprotocol/files";
const HOSTS = ["mcp.example.com"];

function makeServer() {
  const server = new Server(
    { name: "example", version: "1.0.0" },
    { capabilities: { tools: {}, extensions: { [FILES]: { upload: {} } } } }
  );
  // Register the tools/list and tools/call handlers here.
  return server;
}

const app = express();
app.use(hostHeaderValidation(HOSTS), originValidation(HOSTS));
app.use("/mcp", signIn);
const handler = toNodeHandler(createMcpHandler(makeServer, { responseMode: "json" }));
app.all("/mcp", (req, res) => handler(req, res, req.body));
app.listen(3000);
```

A request passes three layers in order. Host and origin validation come first, both from `@modelcontextprotocol/express` and both given the same `HOSTS` list. Sign-in follows, mounted on `/mcp`. The MCP handler is last: `createMcpHandler` receives `makeServer` with `responseMode: "json"`, and `toNodeHandler` from `@modelcontextprotocol/node` wraps the result for the `app.all` route.

**Sign-in.** `signIn` is not imported from a package. It is Express middleware that we write and define above this code. When a token is absent, invalid, expired, or issued for another server, it answers `401` and names our discovery metadata. With a valid token it sets `req.auth`, and handlers see that value as `ctx.http?.authInfo`.

**Capabilities.** The second argument to `new Server` is where upload support is advertised: the extension's name is a key under `extensions`, with the value `{ upload: {} }`, next to `tools: {}`.